Kwame's team at a regional utility reaches Claude through Foundry, and he has been hand-writing HTTP requests in C# because the SDK version pinned in the project offered no dedicated way in. The Anthropic C# SDK added a Foundry client in version 10.1.0, released on 2025-11-18, the same day as 10.0.1. A project held at 10.0.1 or earlier predates it, so Kwame should update the `Anthropic` package to 10.1.0 or later and use that client in place of his own request code. Version 12.0.0 (2025-12-10) listed the Foundry client again among its features. If he also wants raw responses from it, version 12.2.0 (2026-01-14) added support for `WithRawResponse` in the Foundry client.